**Publishing a Linked billing app**

Publishing is the step that lets customers link a Claude Platform OAuth app set up for Linked billing, the beta feature that bills Claude API requests to a customer's Claude organization. It comes after a working test with a test customer, which is a second organization of the operator's own. Until the app is live, only people on its **Test users** list can link it.